When a hosted service needs a browser sign-in before Claude Code can use its tools, the service is running its MCP (Model Context Protocol) server behind OAuth. You first add the server's URL to Claude Code and then complete the sign-in in your browser. To find that URL, check the service's documentation or browse the Anthropic Directory. Notion, Linear, and Sentry are examples of services that work this way.